**Q: Email benchmarks for unsubscribes, conversions, list growth and revenue in Anthropic's performance-report skill?**

The marketing plugin's skill, in the knowledge-work-plugins repository, gives numbers for three of the four. Unsubscribe rate, calculated as unsubscribes / emails delivered, has a benchmark of under 0.5%. Conversion rate, or conversions / emails delivered, sits at 1-5%. List growth rate is (new subscribers - unsubscribes) / total list, and its benchmark is 2-5% monthly. Revenue per email is the exception: the skill defines it as total revenue / emails sent and lists its benchmark as "Varies". Note the denominators, since unsubscribes and conversions are measured against delivered emails while revenue per email is measured against sent ones.